A usage leaderboard for the teams at a solar installation company is nearly done. Its author asks her manager, an organization owner in the company's Claude Enterprise organization, to create the credential, and the manager can't choose the scope she requested.

The cause is the role. Creating an Enterprise Admin API key, the credential for a Claude Enterprise organization's management and reporting APIs, takes either the primary owner role or the organization owner role, and the two have different reach. A primary owner can select any scope. An organization owner can select only Compliance API scopes, and only on a key for their own organization.

The leaderboard needs `read:analytics`, which isn't a Compliance API scope, so the request goes to the primary owner. The organization must also have access to the Claude Enterprise Analytics API before that key is created.